**Planning memo: upgrading to Claude Opus 5.6 while staying on AWS**

Our service runs Claude Opus 5.5 on the Amazon Bedrock Messages API and relies on on-demand compaction, the beta (`compact-2026-09-04`) that lets our code choose when a conversation is summarized. We want Claude Opus 5.6.

**Option A: remain where we are.** The Bedrock Messages API offers the beta for Claude Opus 5.5, 5, 4.8 and 4.7; Claude Sonnet 5.5 and 5; Claude Haiku 5.5; Claude Fable 5.1 and 5; and Claude Mythos 5.1 and 5. Claude Opus 5.6 isn't among them.

**Option B: move to bedrock-runtime.** Its list includes Claude Opus 5.6 plus Opus 5.5, 5, 4.8, 4.7 and 4.6; Sonnet 5.6, 5.5, 5 and 4.6; Haiku 5.5; Fable 5.2, 5.1 and 5; and Mythos 5.2 and 5.1. Calls go through the InvokeModel API, and the beta must travel in the request body.

**Option C: move to Claude Platform on AWS.** Here the beta is on the Messages API for the same Opus, Sonnet, Haiku and Fable versions as option B: Opus 5.6, 5.5, 5, 4.8, 4.7 and 4.6; Sonnet 5.6, 5.5, 5 and 4.6; Haiku 5.5; and Fable 5.2, 5.1 and 5. No Claude Mythos model is listed, which matters because a sister team compacts on Claude Mythos 5.1. Options A and B both cover that model.

**A separate proposal.** Someone suggested adopting message threads under option C. On-demand compaction doesn't work with threads. A thread on Claude Platform on AWS, the Claude API or Claude in Microsoft Foundry accepts one form of threshold compaction instead.